**How Java, PHP, and Ruby now represent a fixed `type`**

A required field with exactly one legal value no longer gets its own enum in the Claude SDKs for API version `2026-10-21`. Ruby SDK v2 declares the field as a constant, PHP stores a string that defaults to that value, and the Java SDK v3 builder supplies it as a `JsonValue`. None of these representations is new to the SDKs. Each copies what the language's text block parameter class already did: `Anthropic::TextBlockParam` in Ruby, `Anthropic\Messages\TextBlockParam` in PHP, and `TextBlockParam` in Java.